Backing up chat history on `PreCompact`, blocking a command, running a linter and posting to Slack on completion are Anthropic's examples of deterministic automation in Claude Code. All are handled by a mechanism that is triggered by lifecycle events and unaffected by compaction. It is configured outside the main context, though output like a blocking error can come back in. These event-driven automations are hooks.